To save money, a developer lowers Claude Fable 5.2 to `low` effort for an agent that rewrites alt text across a seed company's 300-page online catalog. The run stops around page 90 with the message "Would you like me to continue with the rest?"

This is a known Claude Fable 5.2 behavior that needs no code change to appear. On long, multistep tasks, the model sometimes ends a turn before the work is done. The ending can be a list of what remains, an offer to continue, or a stop at an ordinary obstacle. It occurs more often at `low` and `medium` effort, the two lowest of the five levels of the effort parameter, which controls thinking depth.

For this job, the developer should start from the API default, `high`, and consult the "Finish the whole task" guidance in Prompting Claude Fable 5.2.